Priya leads platform engineering at a game studio. Forty people can push to the repository that holds the studio's Claude plugins, and she wants to read every change before it runs on an artist's workstation.

Her concern matches how Claude Desktop on 3P works. When a plugin marketplace (the catalog that lists the plugins) has `installationPreference` set to `"auto_install"` or `"required"`, its plugins reach every device without a question to the user, and their hooks and programs run there. With no pin, whoever can change the marketplace, or runs its server, decides what runs on every device.

A pin fixes the exact version that devices get, so Priya approves each version first. She sets `ref` to the full commit SHA that she reviewed. For a `url` marketplace hosted over HTTPS, she would set `manifestSha256`.